An indemnity is often subject to the contract's overall liability cap but is sometimes uncapped, so its relationship to the limitation of liability clause needs review. The same review asks whether both parties or only one give the indemnity, which events trigger it (breach of reps and warranties, bodily injury, data breach, IP infringement), whether the indemnitee, the party being protected, must mitigate, and how notice, control of the defense and settlement rights work. This is the indemnification checklist Claude is given in the `/review-contract` skill, part of the legal plugin in Anthropic's knowledge-work-plugins repository.